`created_by_ids[]` is the query parameter that narrows a list of scheduled deployments (agents run at set times) to one creator on a self-hosted Claude Managed Agents server. Its value is the person's identity provider subject, percent-encoded. The request must send both the `managed-agents-2026-04-01` and `self-hosted-2026-12-01` betas; otherwise the server lists everyone's scheduled deployments. The subject `server` returns those created with the server API key, which need a review when a departing person had that key.